Eve Legal expanded from managing cases to optimizing firms the month before Anthropic's case study on the plaintiff-law platform. The expansion covered attorney workloads, case prioritization, and revenue projections. Next on Eve's stated roadmap were deeper agentic workflows, multi-step drafting, and agents that learn from a firm's feedback on everything from writing style to case strategy. Co-founder and Chief Product Officer Matt Noe described the direction as "Personalizing it per case, per lawyer, and per organization."